A contract dispute is closed for good, and senior counsel Amara wants to end the record-keeping order. The finance team asks what should happen to the files they kept.

The `--release` mode of the `/legal-hold` skill, in Anthropic's claude-for-legal litigation-legal plugin, asks her for three inputs. The first is confirmation of release authority, usually the signer or the general counsel. The second is the release date. The third is a retention instruction, which answers finance's question: return the material to normal retention, keep preserving it for a defined period, or transfer it to archive.

The release notice is one formal paragraph:

> The litigation hold issued [date] regarding [matter] is released effective [date]. Normal retention resumes.

The skill saves it as `legal-hold-release.docx` in the matter's folder, adds a `history.md` entry, and sets `released: [YYYY-MM-DD]` in `_log.yaml`.